"Can we plan around Claude Opus 5.6 and still get cheaper retries?" The question comes from the lead of a podcast script-editing product on Microsoft Foundry, where refused requests are resent to another model along with long cached transcripts.

The feature behind the cheaper retry is fallback credit, a Messages API beta in which a refusal returns a token and a retry carrying it is billed as if the conversation had been on that model from the start. The answer depends on which Foundry hosting the team uses. Microsoft Foundry (hosted on Azure) offers it for Claude Opus 5.5, Claude Opus 5, Claude Sonnet 5.6 and Claude Sonnet 5.5 only, which leaves out Claude Opus 5.6 and every Claude Fable and Claude Mythos model. Microsoft Foundry (hosted on Anthropic) supports Claude Opus 5.6 in beta, along with Claude Fable 5.2, 5.1 and 5, and Claude Mythos 5.2 and 5.1.